**How to build a Zoom Phone integration, step by step**

The partner-built Zoom plugin in Anthropic's knowledge-work-plugins repository includes build-zoom-phone-integration, a reference skill for Zoom Phone. The skill sets out a common lifecycle pattern of seven steps, in this order.

1. **Provision the account prerequisites.** These are a Zoom Phone license, admin setup and SMS readiness.
2. **Create an OAuth app and its scopes** in Marketplace.
3. **Choose the integration surface.** There are three options. Smart Embed uses an iframe and postMessage. The second option pairs REST with webhooks. URI launch relies on `callto`, `tel`, `zoomphonecall` and `zoomphonesms`.
4. **Capture real-time events.** They can come from Smart Embed events, from webhooks, or from both.
5. **Persist call identifiers and correlate records.** The skill names three identifiers to store: `call_id`, `call_history_uuid` and `call_element_id`.
6. **Apply migration-safe data mapping.** The mapping covers v1 -> v2 -> v3 and has to handle fields that were renamed.
7. **Harden security.** Three measures are named: origin validation, webhook signature validation and least-privilege scopes.

The order puts account and authorization work first, so licensing, admin setup and the OAuth app are in place before a surface is selected. The last step revisits earlier ones: the scopes created in step two should be least-privilege, and any webhooks used to capture events in step four should have their signatures validated.